**Q: I saved a `target_id` for a Claude Tag Bundle's Slack attachment last week, and now looking it up gives me a 404. What would cause that?**

The lookup is Get Bundle Target, which returns one Bundle Target, the Claude Tag API's record of a Bundle attached to a Slack channel or workspace:

```
GET /v1/organizations/claude_tag/bundles/{bundle_id}/targets/{target_id}
```

Two situations are documented as returning 404. One is that `target_id` is the identifier of another Bundle's Bundle Target, meaning it does not belong to the `bundle_id` in your path. The other is that the Bundle Target was detached. Check that the two identifiers belong together, then use List Bundle Targets to see the organization's channels and workspaces that the Bundle is attached to.